**I launched a Claude Code background session with `--agent` using an agent scoped to one project. If it gets resumed from a different directory, does it lose that agent?**

It keeps it, as long as you've trusted the session's workspace. The `--agent` flag, combined with `--bg`, runs a subagent you defined as the session's main agent. When that session later resumes or restarts, Claude Code restores the agent and its tool restrictions. It looks in the session's own directory first, provided that workspace is trusted, so a project-scoped agent still loads.

Should the agent no longer exist, the session continues with the default tools, and its transcript opens with a warning that names the agent. Agent view, which manages background sessions, is in research preview.